A developer at a hotel chain uses Claude Platform on AWS and has an agent that summarizes guest reviews. When she tries to put it on a nightly timer, the request comes back with a 400 error, although her cron expression looks right.

One cause to check is specific to Claude Platform on AWS. There, each run of a scheduled deployment in Claude Managed Agents (beta) creates its session as an IAM role in the customer's AWS account. The role is set on the agent through the `execution_identity` field, with this value:

```json
{"type": "aws_role", "role_arn": "arn:aws:iam::123456789012:role/example-role"}
```

Creating a deployment for an agent without `execution_identity` returns a 400 error. The field can be set only when the agent is created, so she creates another agent with her own role's ARN and points the deployment at it.